A rule of thumb of about 750k words per million tokens holds only for earlier Claude models. Applied to a newer model, it would overestimate how much text fits, because the same 1M tokens there covers roughly 555k words, which is around 2.5M Unicode characters. The difference comes from the current Claude tokenizer, first introduced with Claude Opus 4.7, while the 750k figure belongs to models before it.